A role can reach a Connector through a tool-access grant on that connector or one of its tools, or solely through a grant covering all connectors. The beta Claude Connectors API for Claude Enterprise organizations marks the first case `connector` and the second `all_connectors`, and uses null for entries whose `permission` is `blocked` or `unknown`. These values fill the `granted_via` field of List Connector RBAC Roles, which locates a grant without identifying the grant that decided the level.